**Q: What should a brand audit prompt in Claude Cowork actually say?**

Cover four things: the reference files by name, what to flag, how to group the results, and a count of passing assets. An example for Claude Opus 5.5:

```
Audit every PNG and JPG in this folder against brand-meridian-2025-q2.pdf and legal-required-copy.txt.

Flag:
  • the old 2024 logo
  • off-brand hex codes (#0052B3 instead of #004B9F, #D4AF37 instead of #C9A961)
  • missing or undersized legal copy

Group by violation type. For each one give me filename, issue, guideline value, asset value, and confidence. End with how many assets passed all checks.
```

The first file is the brand-guidelines PDF and the second lists required legal copy. Swap in your own filenames, and pair each off-brand hex code with the approved one.